A developer at a bike rental shop wants to add an AI helper to the booking site. Before designing anything, she wants the smallest Python script that sends one line of text to Claude and prints what comes back.

A basic request to the Messages API does this. With the Anthropic Python SDK, she creates a client with `anthropic.Anthropic()` and calls `messages.create` with three arguments:

```python
import anthropic

message = anthropic.Anthropic().messages.create(
    model="claude-opus-5-6",
    max_tokens=1024,
    messages=[{"role": "user", "content": "Hello, Claude"}],
)
print(message)
```

The `model` argument picks the model, here `claude-opus-5-6`. The `max_tokens` argument, set to 1024, limits the length of the output. The `messages` argument is a list of turns, each with a `role` and `content`, and this list has a single `user` turn. Once the greeting works, she can replace "Hello, Claude" with a customer's question about bike sizes.